# Collecting several candidate answers per prompt from Claude in an OpenAI-style script

Evaluation scripts written for OpenAI often request many samples in one call. Anthropic's OpenAI SDK compatibility layer requires `n` to be exactly 1 and returns a 400 error otherwise, so five samples take five calls. This Python version targets Claude Opus 5.6.

```python
import os

from openai import OpenAI

client = OpenAI(
    api_key=os.environ.get("ANTHROPIC_API_KEY"),
    base_url="https://api.anthropic.com/v1/",
)

samples = []
for _ in range(5):
    response = client.chat.completions.create(
        model="claude-opus-5-6",
        messages=[{"role": "user", "content": "Name a new hiking app."}],
    )
    samples.append(response.choices[0].message.content)
```

**Plan for the extra requests.** The layer has the same rate limits as Anthropic's `/v1/messages` endpoint, so size the loop against those standard limits.

**Leave `top_p` alone.** The layer forwards it to the model, and Claude 4.7 and later models (Opus 5.6 among them) and Claude Mythos Preview return a 400 error unless it equals the default, `0.99`. Supplying it together with `temperature` also causes a 400 error.

**Remove logic that depends on ignored fields.** Ranking candidates with `logprobs` or `top_logprobs` won't work, and neither `seed`, `presence_penalty`, `frequency_penalty` nor `logit_bias` changes anything. The layer likewise disregards `metadata`, `user`, `store`, `service_tier`, `prediction`, `audio`, `modalities` and `reasoning_effort`.

**Revisit the prompt.** If it went through many rounds of adjustment against OpenAI models, it likely suits them specifically. Anthropic's Prompting best practices guide is the reference for reworking it for Claude.